# Worked example: a study plan for a developer building a long-running agent

A developer is building an AI agent on Claude and has three questions. What will a request cost? How can many requests be sent at once? How can the agent keep going on a long task? She turns to the Claude Academy course "Give Claude the right context" and finds that its third and fourth modules match her questions. The two modules that precede them are "Put a file in a request" and "Answers that point to their sources".

**Cost and volume.** The third module, "Count, cache, and batch", has four lessons:

1. Check a request's size and cost before you send it
2. Use prompt caching for system prompts and documents
3. Cache a conversation that has many turns
4. Send Claude hundreds of requests in one batch

Lesson 1 addresses her cost question and lesson 4 her volume question. Lessons 2 and 3 treat caching for two kinds of content: system prompts and documents in one, multi-turn conversations in the other.

**Long tasks.** The fourth module, "Keep an agent inside its context window", has three lessons:

1. Use tokens efficiently so your AI agent can finish long tasks
2. Use server-side compaction to keep your AI agent working on long tasks
3. Use the memory tool to save details your AI agent needs later

The first two speak directly to her third question, and the memory tool lesson covers storing details for the agent's later use.

**Finishing.** The memory tool lesson is the final lesson of the course. After it she reaches the course's only quiz, sets aside the 10 minutes listed for it, and then moves on to the completion badge.